A saved Claude API response reveals which generation of the code execution tool produced it, even when the original request is gone. If the sandbox output has a type that begins with `bash_` or `text_editor_`, specifically `bash_code_execution_result` or one matching `text_editor_code_execution_*_result`, the request used `code_execution_20250825` or a later version. If the type has no such prefix and reads `code_execution_result`, the request used the legacy Python-only tool, `code_execution_20250522`. The three current versions can't be told apart this way, since they return the same documented blocks.